**Code runs but the type checker complains: Claude messages in Python**

Two complaints can show up after installing `anthropic` 2.0.0 that concern static typing only. In the first, `{"role": role, "content": text}` is refused when `role` may be either `"user"` or `"assistant"`, since no single type in the `MessageParam` union fits; building the dict separately for each role resolves it. In the second, pyright objects to indexing the content of a beta message that might be a system message with none. Ruling out the `"system"` role beforehand clears it, and so does `message.get("content")`.